The `azure` credential supplier on a self-hosted Claude Managed Agents server produces Microsoft Entra ID tokens that name the server's Azure identity and no person. A model gateway that must know which person is calling therefore needs the `oauth_exchange` supplier, which gets tokens through an HTTP callback that you build. Before you rely on `azure`, run a turn through your gateway under the identity that your servers will use.